**Q: I'm new to Anthropic's financial-services repo. If I ask the Market Researcher plugin for a competitive landscape deck, what order does the analysis go in?**

The competitive-analysis skill, which ships in the market-researcher plugin of the anthropics/financial-services GitHub repository, gives Claude an analysis workflow numbered from Step 0 to Step 9:

- Step 0: industry-defining metrics
- Step 1: market context
- Step 2: industry economics
- Step 3: target company profile
- Step 4: competitor mapping
- Step 5: positioning visualization
- Step 6: competitor deep-dives
- Step 7: comparative analysis
- Step 8: strategic context
- Step 9: synthesis

Because the count starts at zero, there are ten steps in all. The workflow opens by choosing the metrics the industry runs on and closes with a moat assessment of each competitor.